A treasurer at a crypto fund is one of several people who must approve transfers, and the raw transaction he is asked to sign is hard to read. He wants to understand it before putting his name on it. In Anthropic's guide "The AI Investment Firm," the entry for digital asset firms lists exactly this among its distinctive processes: unsigned transactions are decoded and simulated, so the signers can see what they're approving. The other distinctive process is treating on-chain data like any other market data. As places to start with Claude, the guide recommends engineering, smart-contract review, and exchange-versus-chain reconciliation, which compares exchange records against the blockchain. The treasurer's approval step sits alongside that engineering and reconciliation work.